**Why a deleted Claude Design project doesn't return in a bulk move**

A project that has moved once from standalone Claude Design to Claude gets passed over by later multi-project moves, "Move everything" included, even when its artifact is gone. Dead links and lost edits, comments, and Claude-side sharing are further results of deleting a moved project's artifact. The outcome is permanent when the artifact belongs to another person, for example a Primary Owner who received it after the original owner left. No new move is possible then, leaving just the read-only standalone copy and its download.